# Sorting drill: where should a Claude Fable 5 agent put this?

A long-running Claude Fable 5 agent is migrating a billing database. It has three outlets: memory notes for future runs, a `send_to_user` tool and its final message. The tool has an object `input_schema` with one required `string` property, `message`, and the description "Display a message directly to the user. Use this for progress updates, partial results, or content the user must see exactly as written before the task finishes." Claude Fable 5 rarely calls it unless the system prompt says to, so assume that instruction is present.

| Item | Destination | Reason |
|---|---|---|
| A generated SQL snippet the user must run now | `send_to_user` | A deliverable needed exactly as written |
| "1,200 of 5,000 rows copied" | `send_to_user` | A progress update with specific numbers |
| An answer to a question asked mid-loop | `send_to_user` | A direct reply |
| "Checking the indexes next" | Not `send_to_user` | Routing narration or reasoning there defeats the tool's purpose |
| The user's correction about date formats | A new note | Corrections and confirmed approaches are recorded, with why they mattered |
| A refinement of a lesson already stored | The existing note | Update instead of duplicating |
| A table layout already in the repo | No note | What the repo or chat history records is not saved |
| A stored lesson found to be wrong | Delete the note | Wrong notes are removed |
| The overall result | Final message | It opens with one sentence on what happened |

The note rows follow the suggested memory prompt, which also asks for one lesson per file with a one-line summary at the top. The last row follows the suggested readability addendum: after unwatched work, the message re-grounds the reader, avoids arrow chains, hyphen-stacked compounds and invented labels, explains each identifier in its own clause, and chooses clear over short.